To start a Claude Managed Agents session working and still receive its opening events, a TypeScript client needs the event stream open before the first message is sent. Reading from the stream comes last, in a `for await` loop. The message travels in an `events` array, as a `user.message` event whose `content` holds a text block.

```ts
// 1. open
const stream = await client.beta.sessions.events.stream(session.id)
// 2. send
await client.beta.sessions.events.send(session.id, {
  events: [{ type: 'user.message', content: [{ type: 'text', text: 'Hello' }] }],
})
// 3. consume
for await (const event of stream) { /* ... */ }
```

This sequence of beta SDK calls is known as stream-first, then send.